Sketching a school-timetable assistant on a whiteboard, Amara draws one box for finding out what a server can do and a second box for running those actions. She expects to need a separate helper object for each in her TypeScript code.

The TypeScript SDK for the Model Context Protocol (MCP), version 2.0.0 or higher, needs only one. `Client`, imported from `"@modelcontextprotocol/client"`, is the single object through which a program talks to an MCP server. Listing the tools and calling a tool are both methods on it. In the "Build an MCP client" tutorial, the `MCPClient` class stores that object as `this.mcp`, connects it over a transport and then lists tools from it:

```typescript
await this.mcp.connect(this.transport);
const toolsResult = await this.mcp.listTools();
```

Here `this.transport` is a `StdioClientTransport`, which holds the command that starts the server. Amara merges her two boxes into one `Client`.